**My system prompt tells Claude to stay on topic. Is my offering non-promptable now?**

*I wrote a strict system prompt saying to discuss only our product. That should do it, I think?*

A system prompt alone isn't enough. A non-promptable offering has to reliably limit the instructions Claude receives, the output your customers get, or both, and a limit counts only when your product enforces it. To qualify, the product needs guardrails that enforce those limits.

If customers can type their own requests, instructions are still considered open-ended even with your system prompt in place. If they can also get back whatever they ask for, the offering is promptable. That affects which customers you can serve with Enterprise Frontier Safeguards (EFS) or, on certain models, zero data retention (ZDR).